**Our firm is just starting with AI. What advice has Rogo given to financial institutions in that position?**

Anthropic put that question to Strib Walker, Head of Product at the finance AI platform Rogo, and his answer centered on operationalizing AI effectively, which he called a big part of getting started. He agreed that strong underlying intelligence is important, but cautioned that making it usable in real workflows takes time and effort. Concretely, he said, it means building three things around the AI: processes, integrations, and validation layers.